Away from your desk, there are two ways to hand work to Claude Code. On an iOS or Android phone, install the Claude app and open its Code tab. If you would rather send a task by message from whichever Apple device is nearby, add the iMessage plugin by running `/plugin install imessage@claude-plugins-official` in Claude Code. The part after the `@` names the official plugin marketplace that the plugin comes from.